An MCP client had to read the WWW-Authenticate header and, when it was missing, probe for OAuth 2.0 protected resource metadata itself, whereas an MCP server was expected, but not forced, to send the header. In normative terms, clients "MUST interpret the WWW-Authenticate header, and fallback to probing for metadata if not present," and servers "SHOULD return the WWW-Authenticate header." This split came from Model Context Protocol proposal SEP-985 (created 2025-07-16, now Final). Changes made after its finalization appear only in the current specification.